**Stalling on hard calls, or overflowing the context window?**

Two distinct problems point to two ways of using a second Claude model. If the work is larger than a single context window, divide it and pass the pieces to lower-cost models; this is the orchestrator strategy. If a lower-cost model does well except at difficult decisions, give it an advisor. An advisor that is never consulted contributes nothing, so measure how often the model asks, and first find what the advisor's model would cost running alone at low effort.